**`tool_choice` and version 0.21.0 of the Anthropic TypeScript SDK**

The `tool_choice` parameter was added to the Anthropic TypeScript SDK (anthropic-sdk-typescript) in version 0.21.0, released on 2024-05-16. Two other tool features came with it: image block params inside `tool_result.content`, and streaming for `tool_use` blocks. The release fell between the tool use beta of version 0.20.0 (2024-04-04) and general availability of tool use in version 0.22.0 (2024-05-30).